# Code review: a Node.js verifier for Claude Code session tokens

The function under review uses `jose` to check `CLAUDE_CODE_SESSION_ACCESS_TOKEN`, the JWT that sessions carry in a Claude Code self-hosted environment (public beta for Team and Enterprise plans). `JWKS` is the key set built with `createRemoteJWKSet`, and `jwt` is the token with `sk-ant-cc-` already removed.

```typescript
const { payload } = await jwtVerify(jwt, JWKS, { issuer: "ccr" });
const act = payload.act as { email?: string; sub?: string };
const createdByUser = act?.email !== undefined;
```

**Audience is missing.** Without it, a token issued to another organization's environment passes. `aud` is an array that has to contain your environment ID, the `ccpool_...` value found in the environment's detail dialog on the **Cloud environments** admin page and repeated in the `ccr:pool_id` claim.

**Algorithms are unrestricted.** Only ES256 (ECDSA on the P-256 curve with SHA-256), ES384, and ES512 are acceptable `alg` values. The signature is then checked against the key whose `kid` matches the header.

**Role is ignored.** Environment secrets, runner tokens, and work orders are signed with the same key set, so a good signature does not distinguish them. Require `ccr:role` to be exactly `session_worker`.

**The user test is wrong.** `act.email` is present only when the surface that created the session recorded an address. The reliable field is `act.sub`, which reads `user:<id>` for an Anthropic user and carries an `agent:` subject when the organization's service identity created the session. Test for the prefix rather than for missing claims.

```typescript
const { payload } = await jwtVerify(jwt, JWKS, {
  issuer: "ccr",
  audience: "ccpool_...",
  algorithms: ["ES256", "ES384", "ES512"],
});
if (payload["ccr:role"] !== "session_worker") {
  throw new Error("token is not a session_worker token");
}
const act = payload.act as { email?: string; sub?: string };
const createdByUser = act?.sub?.startsWith("user:") ?? false;
```